Section 4, Legal Entitlement, of the claude-code-playground Individual Contributor License Agreement (CLA) v2.2 has the contributor represent that they are legally entitled to grant the license. It also addresses employers. If an employer has rights to intellectual property the contributor creates that includes the contributions, the contributor represents one of three things: that they received permission to contribute on that employer's behalf, that the employer waived such rights for the contributions, or that the employer executed a separate Corporate CLA with Anthropic, PBC.